**Now that chat and Cowork are merged, I assume the Analytics API returns one blended activity number per person. True?**

That isn't the case. Unified Claude brings chat and Claude Cowork together, but the Claude Enterprise Analytics API reports each member's unified Claude activity in two parts. The first part is chat. The second is sessions, which covers the cloud sessions where agentic work runs (Claude running code or working with files) and also the Cowork desktop app. Because the parts are separate, you can see how each member's activity splits between chat and sessions and follow how that split shifts over time. Only your organization's Primary Owner can turn on the Analytics API and create the key.